# Troubleshooting: MCP Inspector shows a generic fetch error for an HTTPS server

**Symptom.** Connecting the MCP Inspector to an MCP server such as `https://localhost` fails with a generic fetch error. The server's certificate is self-signed or was issued privately.

**Why accepting the certificate in the browser changes nothing.** All Inspector clients open their MCP connections from Node. The web client is no exception, since its backend makes the connection and the browser does not. The trust has to be given to Node.

**Preferred fix.** Point Node's `NODE_EXTRA_CA_CERTS` at a PEM file containing the extra CA certificates, or the self-signed certificate itself. Node trusts these on top of its bundled certificates. The file is read once at startup, so set the variable before launching and relaunch after changing the file.

```bash
NODE_EXTRA_CA_CERTS=./local-ca.pem mcp-inspector
```

**Blunter fix.** `NODE_TLS_REJECT_UNAUTHORIZED=0` switches off certificate verification for every TLS connection the process makes, including those to OAuth servers. Restrict it to local development.

**Other variables worth checking in the web backend.** Outbound MCP connections follow the standard `HTTPS_PROXY`, `HTTP_PROXY` and `NO_PROXY` variables, so look at what your shell exports. To keep a record of an attempt, name a file in `MCP_LOG_FILE`, and the backend appends its structured log there as JSON lines. While relaunching repeatedly, `MCP_AUTO_OPEN_ENABLED=false` keeps the browser from opening each time.

```bash
NODE_EXTRA_CA_CERTS=./local-ca.pem \
MCP_LOG_FILE=./inspector.jsonl \
MCP_AUTO_OPEN_ENABLED=false \
mcp-inspector
```